**I'm just a regular member of our Slack channel, no admin rights. Can I set up a recurring job for Claude? My boss worries it could get into systems it shouldn't.**

Yes, you can. In Claude Tag, any member of a channel can create, list, or disable scheduled jobs in that channel. A scheduled job runs with the channel's credentials, so the person who creates it can't reach anything the channel itself can't reach.

Members can also write channel memory, and they can remove Claude from the channel, unless your Slack admin restricts that:

```
/remove
```

Owners and channel managers can take these same actions in the channel.